**After a Transcript lands in our customer-owned bucket, can the role that wrote it read it back out?**

No. For Enterprise Frontier Safeguards (EFS, in beta) customer-owned storage on Amazon S3, the IAM role ending in `transcripts` writes Transcripts under the `transcripts/` prefix. It can also list their versions and permanently delete them. Reading a Transcript is outside what it can do, even though it holds `kms:GenerateDataKey` and `kms:Decrypt` on your bucket's KMS key.

The role ending in `review` can't read a Transcript either. That role works with Safety Cases, summaries, Safety Notices and your team's responses, which sit under separate prefixes.